After an editor aborts a bulk job, a crossword publisher's admin page immediately tries to show a download link and a finish time. Both are blank, and the page crashes.

The page is reading the reply to a cancel call in the Message Batches API, which describes a batch that is still winding down. The documented example looks like this:

```json
{
  "id": "msgbatch_013Zva2CMHLNnXjNJJKqJ2EF",
  "type": "message_batch",
  "processing_status": "canceling",
  "request_counts": {
    "processing": 2,
    "succeeded": 0,
    "errored": 0,
    "canceled": 0,
    "expired": 0
  },
  "ended_at": null,
  "created_at": "2024-09-24T18:37:24.100435Z",
  "expires_at": "2024-09-25T18:37:24.100435Z",
  "cancel_initiated_at": "2024-09-24T18:39:03.114875Z",
  "results_url": null
}
```

In this `message_batch` object, `results_url` and `ended_at` are both `null`, while `cancel_initiated_at` holds a timestamp. The counts list 2 requests under `processing` and 0 under `canceled`. The admin page should tolerate those nulls, display the `cancel_initiated_at` time, and poll until `processing_status` moves from `canceling` to `ended`.